**If I archive an agent or an environment in Claude Managed Agents, does that kill the sessions using it? I assumed it works like a stop button.**

It doesn't stop them. Existing sessions continue after their agent or environment is archived. What changes is session creation: a new session can no longer reference the archived agent or environment.

So the effect lands on your next run, not the current one. Any job that loads the stored ID of that agent and calls `sessions.create()` won't be able to use it. The archived resource is also read-only from then on, and there is no unarchive, so don't archive a production agent or environment as routine cleanup.